A game studio producer is building a weekly export. For each to-do she wants its board column, what blocks it, how many smaller pieces it has and a link people can click, but she doesn't know what to ask for.

The asana-api skill's reference in anthropics/claude-tag-plugins lists key Asana task fields to request through the `opt_fields` parameter: `name`, `notes`, `html_notes`, `completed`, `completed_at`, `assignee`, `assignee_status`, `due_on`, `due_at`, `start_on`, `projects`, `memberships`, `parent`, `num_subtasks`, `tags`, `custom_fields`, `dependencies`, `dependents`, `followers`, `permalink_url`, `created_at` and `modified_at`. The `memberships` field gives project plus section, which covers her column question. Her request names the fields she needs:

```
GET /tasks/TASK_GID?opt_fields=name,memberships,dependencies,num_subtasks,permalink_url
```